**Q: I'm sending a schema in `output_config.format` and parsing `response.content[0]`. Is that safe?**

Change two things. With structured outputs, the Claude API feature that makes a response follow a JSON schema, you read the JSON from the response's last `text` block rather than from a fixed first position. You also check `stop_reason` first: read the JSON when it's `end_turn`, because with another stop reason the JSON can be missing or incomplete.

In Python, given a `response` from `client.messages.create(...)`:

```python
import json

if response.stop_reason == "end_turn":
    text_blocks = [block for block in response.content if block.type == "text"]
    data = json.loads(text_blocks[-1].text)
else:
    print(f"JSON might be missing or incomplete: {response.stop_reason}")
```

A `max_tokens` stop reason, which signals a response cut off at the token limit, falls into the second branch.